A radio station's archive team keeps its infrastructure settings in Git and wishes the Claude agent that tags old broadcasts could be kept there too. At present their Rust service rebuilds the agent's definition each time it boots.

Claude Managed Agents (beta) treats an agent as a persistent resource. It is created one time, it gets an ID, and later code refers to it by that ID, so rebuilding it at every boot is unnecessary. The recommended approach also grants the team's wish: write the agent and its environment as version-controlled files and sync them with the `ant apply` command. The Rust service then works with the IDs, passing them when it starts a session through `client.beta().sessions()`. If the team ever must create these resources from code, the calls belong in a setup step that stores the IDs.